**One subscription per `events/poll` or `events/stream` request**

`events/poll` and `events/stream`, the poll and push methods of the Model Context Protocol (MCP) Events extension, each carry exactly one subscription per request. SEP-3415 (created 2026-10-05, Final) provides no batching in the protocol. It treats batching as a transport-level concern, and HTTP/2 multiplexing makes a separate request for each subscription cheap. A client that has many subscriptions and runs on HTTP/1.1 should expect to coalesce them at the transport and not in the protocol.